**Disappointing numbers from our first Claude eval run. Before I tell my manager the model can't handle the job, could the eval be at fault?**

It could, and two patterns are worth ruling out.

Look first for cases with a 0% pass rate across every variant you tried. Such a case is more often broken than hard. Running its reference answer through the grader is a quick spot-check.

Next, question the ground-truth labels, meaning the expected answers that outputs are scored against. Wrong labels put a cap on measurable accuracy for reasons that have nothing to do with the model. Borrowing cases from a well-known dataset doesn't remove this risk, because widely used benchmarks routinely carry meaningful label error. Independently re-deriving the answers for ten sampled cases checks whether the labels hold up.